Svetlana administers cloud tooling at a company that reaches Claude through AWS. A teammate pasted her a command for hiding old memory-cleanup jobs, but it points at `api.anthropic.com` with a bearer key, and what she holds is AWS credentials.

On Claude Platform on AWS, archiving a dream (an asynchronous job that reorganizes a memory store) uses a regional host and a SigV4-signed request:

```bash
curl https://aws-external-anthropic.$AWS_REGION.api.aws/v1/dreams/$DREAM_ID/archive \
    -X POST \
    -H 'anthropic-version: 2026-10-21' \
    -H 'anthropic-beta: dreaming-2026-04-21' \
    --aws-sigv4 "aws:amz:$AWS_REGION:aws-external-anthropic" \
    --user "$AWS_ACCESS_KEY_ID:$AWS_SECRET_ACCESS_KEY" \
    -H "x-amz-security-token: $AWS_SESSION_TOKEN" \
    -H "anthropic-workspace-id: $ANTHROPIC_AWS_WORKSPACE_ID"
```

The access key and secret go in `--user`, the session token in `x-amz-security-token`, and the workspace in `anthropic-workspace-id`. The Dreams API is in research preview. Svetlana should cancel any `pending` or `running` dream first, because archiving those returns a 400 error, and remember that archiving is permanent.